The deal is signed, and a paralegal at a large firm wants the finished engagement out of her working set without losing its record. In the commercial-legal plugin from anthropics/claude-for-legal, the matter-workspace skill, which manages one folder per client matter, has a subcommand for this:

```
/commercial-legal:matter-workspace close acme-msa-2026
```

Four steps follow. The skill confirms that `matters/acme-msa-2026/` exists. It appends a "Closed" entry with today's date to `matters/acme-msa-2026/history.md`, the matter's event log. It moves the folder to `matters/_archived/acme-msa-2026/`, where the files stay readable, since archiving is not deletion. The fourth step is conditional: if the matter she closed was the active one, the `Active matter:` line in the practice-level CLAUDE.md is set to `none — practice-level context only`.